**My LLM gateway has no token-counting route. Will Claude Code break?**

We shipped inference first and haven't built token counting. Is that a blocker before we let people use Claude Code through it?

It isn't. Token counting is optional in all three gateway formats: `/v1/messages/count_tokens` for Anthropic Messages, `/model/{model}/count-tokens` for Amazon Bedrock InvokeModel, and `count-tokens:rawPredict` for Google Cloud's Agent Platform. Without the endpoint, Claude Code works out context usage as an estimate based on character counts.

Operators of the Claude apps gateway, Anthropic's self-hosted gateway, should know one exception. There, a `501` from token counting can lead Claude Code to send a billed model request for the count, in `/login` sessions and in Claude Desktop sessions whose gateway policy has `code` settings.